**Decision guide: should you use cache diagnostics?**

Four questions determine whether cache diagnostics, a Claude Platform feature, fits your situation.

**1. Is your problem an unexplained prompt cache miss?** The feature exists for this case. Given the `id` of your previous response, the API compares two consecutive requests and reports which part of the prompt prefix diverged: the model, the system prompt, the tools, or the message history. Use it when you want the root cause identified and are otherwise left guessing.

**2. Which platform do you call?** Cache diagnostics has stable status. It is supported as stable on the Claude API and on Claude Models on Google Cloud (Anthropic managed).

**3. Is your model supported?** Look for its identifier in this table.

| Family | Supported model IDs |
| --- | --- |
| Fable | `claude-fable-5-2`, `claude-fable-5-1`, `claude-fable-5` |
| Mythos | `claude-mythos-5-2`, `claude-mythos-5-1`, `claude-mythos-5`, `claude-mythos-preview` |
| Opus | `claude-opus-5-6`, `claude-opus-5-5`, `claude-opus-5`, `claude-opus-4-8`, `claude-opus-4-7`, `claude-opus-4-6`, `claude-opus-4-5-20251101` |
| Sonnet | `claude-sonnet-5-6`, `claude-sonnet-5-5`, `claude-sonnet-5`, `claude-sonnet-4-6` |
| Haiku | `claude-haiku-5-5`, `claude-haiku-4-5-20251001` |

**4. How does it relate to zero data retention (ZDR)?** Eligibility for ZDR is "qualified", with restrictions for Covered Models. Prompts and Claude's outputs are not stored. What the API does keep, briefly, is a fingerprint consisting of cryptographic hashes and token-count estimates, which lets it compare the next request with the current one.

If the four answers line up, add the `diagnostics` object to your requests and pass each response's `id` forward as `previous_message_id`.